**Finding out where Claude Desktop got its configuration**

A Claude Desktop 3P configuration can be delivered through an MDM profile, a bootstrap server, or the Enterprise Admin Console that Anthropic hosts. When setup with the console doesn't produce the expected result on a device, an administrator needs to know where the app read its settings from. To see that, open the **Help** menu in Claude Desktop, choose **Troubleshooting**, and select **Generate Diagnostic Report**.